# Code review: a helper script for moving an MCP tunnel to a new root CA

The pull request automates part of a certificate authority (CA) replacement for a Claude Enterprise MCP tunnel on Helm, where the team supplies the server certificate through `serverCertSecret`.

```bash
# run in the existing certificate directory, after saving the new root over ca.crt
openssl x509 -in ca.crt -noout -fingerprint -sha256
kubectl -n mcp-tunnel rollout restart deployment/mcp-tunnel
echo "safe to revoke"
```

**Comment 1, on the overwrite.** The new root's certificate belongs in a new directory, saved there as `ca.crt`. Writing it over the old file means this script fingerprints the wrong CA. The description also suggests reusing a shared CA. Please create a self-signed root in the certificate system instead, dedicated to the tunnel and meeting all of its CA certificate requirements.

**Comment 2, on the fingerprint.** Run this from the old CA's directory to get lowercase hex without colons, and record the output:

```bash
openssl x509 -in ca.crt -noout -fingerprint -sha256 | cut -d= -f2 | tr -d : | tr A-F a-f
```

**Comment 3, on the restart.** The restart has to run in each cluster, and starting it isn't enough. Wait for the rollout to end, and confirm that this command lists no old pod:

```bash
kubectl -n mcp-tunnel get pods -l app.kubernetes.io/component=gateway
```

**Comment 4, on missing steps.** After preparation, the order is: record the old fingerprint, create the new CA, add it to the tunnel with an Owner, deploy a certificate from it, stop serving the old certificate, test the tunnel, revoke the old CA. The script skips adding, deploying and testing. Remove "safe to revoke", because only a passing tool-call test justifies that message.